**I copied the Docker Compose recipe for Claude Code self-hosted runners. I assume it already has sensible resource limits?**

It has none. The Docker Compose recipe and the Kubernetes recipe for self-hosted environments (public beta on Team and Enterprise plans) both run `--capacity 4` without CPU or memory limits, so you need to add them.

When `--capacity`, the cap on concurrent sessions, is above one, multiply one session's values by it. That many sessions can be running in the container together, and idle ones count. With the starting values of 4 GiB of memory, a 2 CPU request and a 4 CPU limit per session, capacity 4 works out to 16 GiB, a request of 8 CPUs and a limit of 16 CPUs.